**Dropping effort for easy follow-ups**

*So my Claude API assistant does one heavy analysis, then the user asks little follow-ups. I thought I'd be clever and lower the top-level effort setting for those to speed them up. Good idea?*

The goal is reasonable, but the top-level change can work against it. Top-level effort is a request setting, and changing a request setting mid-conversation can restart the prompt cache. A restart means reprocessing the conversation prefix, which adds to the wait before the first token.

Use per-message effort instead. It is an append-only form, so it adjusts effort partway through without changing the top-level setting. Effort is also a tradeoff that exchanges capability for seconds, so run your eval to confirm that the follow-up answers remain good enough.